**Self-test: naming more than one Claude beta**

A beta is an experimental Claude API feature that a request enables by name. In these questions `feature1`, `feature2` and `feature3` stand for real beta names.

**Questions**

1. Write the argument that enables two betas in the Claude Python SDK, then in TypeScript and Ruby.
2. How do the PHP and C# SDKs write the same list?
3. Which Claude SDK uses a typed slice, and which chains method calls?
4. What does the Rust SDK use for two betas?
5. On the Claude Platform CLI, must multiple betas share one flag?
6. A raw request has three `anthropic-beta` headers, one name in each. What does the Claude API do with them, and where does this fail?

**Answers**

1. Python takes `betas=["feature1", "feature2"]`. TypeScript and Ruby both take `betas: ["feature1", "feature2"]`.
2. PHP writes `betas: ['feature1', 'feature2']`, and C# writes `Betas = ["feature1", "feature2"]`.
3. Go uses the typed slice `Betas: []anthropic.AnthropicBeta{"feature1", "feature2"}`. Java chains one call per name: `.addBeta("feature1").addBeta("feature2")`.
4. Rust passes both names to one method, `.betas(["feature1", "feature2"])`.
5. No. A single flag with commas, `--beta feature1,feature2`, works, and so does a repeated flag, `--beta feature1 --beta feature2`.
6. The Claude API reads all three headers and treats them like `anthropic-beta: feature1,feature2,feature3`. Claude Models on Google Cloud (Google managed) honors only one `anthropic-beta` header and ignores the others, so on that platform the names must share one comma-separated header or the remaining betas have no effect.